**`--network none` with a Unix socket proxy**

`--network none` cuts the Docker container of a Claude Code or Agent SDK agent off from external networks, so DNS lookups and direct connections to other hosts fail inside it. Access is restored by running a proxy on the host and mounting its Unix socket:

```bash
docker run --network none \
  -v /var/run/proxy.sock:/var/run/proxy.sock:ro \
  agent-image
```

The proxy can be set up to enforce domain allowlists, inject credentials, and log all traffic. The agent can still send data to any domain on the allowlist, so allow only the ones it needs.